A new analyst at a consultancy links her research tool to Claude and goes looking for a study that a colleague mentioned over lunch. It doesn't appear, although her own projects do. She wonders whether the setup failed.

The tool is Remesh, a research platform for structured conversations with hundreds of participants at once, and the link is the Remesh connector for Claude. Access through this connector is permissioned through each user's Remesh account. A user only sees the workspaces and conversations that the account can access, so a study outside her account's access stays out of view in Claude as well.

The thing to check is whether her Remesh account can access the colleague's workspace and conversation. One further condition applies to anyone adding the connector: it requires a Remesh subscription.